Memory stores are unavailable to one kind of session on Claude Models on Google Cloud (Anthropic managed): sessions that run in a self-hosted sandbox, a beta feature there. A design that needs memory stores has to account for that before choosing to self-host. Authentication differs too. An environment key is the wrong credential on this platform, and Google Cloud credentials are what the self-hosted sandbox worker presents.